**Q: I'm sorting out permissions before I let Claude publish documents through the Zoom plugin. My notes say that creating a Zoom Doc needs the `docs:write:import` scope. Did I write that down correctly?**

You did. The "Create a Zoom Doc" example in the zoom-mcp skill of the partner-built Zoom plugin, found in Anthropic's knowledge-work-plugins repository, has a Required Scope heading, and `docs:write:import` is the single entry under it. A scope is a permission attached to your Zoom access. This one applies to the example's task, which creates a document by calling `create_file_with_content` on the dedicated `zoom-docs-mcp` server. For help choosing an auth model, scopes and redirect flow for a Zoom app more generally, the plugin also offers the `/setup-zoom-oauth` workflow.